**How many tools does the Cafeteria connector expose in Claude, and what are their exact names?**

The Cafeteria connector for Claude provides five tools:

- `custom_table_offer`
- `mention_count`
- `query_cafeteria_tables`
- `request_custom_table`
- `top_entities`

Through these tools, brand and research teams with a Cafeteria account can query Cafeteria's research on young consumers, which it calls Gen Next. The connector's capabilities are finding what is most mentioned for a topic, analyzing named brands or topics side by side, running read-only ClickHouse SQL against documented Cafeteria tables, and showing an offer for a custom research table, with the request sent to the Cafeteria team only if the user asks for it.